**Why Anthropic hears about a request before the destination does**

If a Claude Code session running behind a self-hosted Agent Proxy calls an HTTPS service, even on a nonstandard port, the proxy decrypts the connection and describes the request to Anthropic ahead of forwarding any of it. Plain HTTP requests are described the same way. Traffic bound for the Anthropic API can follow different handling. This advance description, sent from the proxy in your network, is called a check.